**Describing a quality you can't put into words**

A songwriter loved working on lyrics with an older Claude model, and the newer one feels off to him. Each time he tries to write down what he wants, he gets no further than "be more like before."

Claude can write the description for him. A user who isn't sure how to describe the qualities they are looking for in a new model can ask Claude to review some of the conversations they most appreciated and to craft instructions for itself based on them.

He might pick three favorite lyric sessions and say: "Review these conversations, which I really valued, and write instructions for yourself based on them." The result can serve as custom instructions in a Claude project for his songwriting. The approach has limits, because personalization can only go so far toward replicating a specific model's character.